Updating all installed plugins in a single step isn't possible in Claude Code, because no command does that. What you can do is update together the plugins that came from one marketplace, with its listing refreshed along the way and a report of any plugin that still needs your own update. For that, run `/plugin`, select the marketplace on the **Marketplaces** tab, and choose **Update marketplace**.